**`file_id` in Add Session Resource**

`file_id` is a required body parameter of the Claude API's beta Add Session Resource endpoint, `POST /v1/sessions/{session_id}/resources`. It holds the ID of a previously uploaded file, given as a string with a minimum length of 1 and a maximum length of 128 characters. Because it refers to an existing upload, the file has to be uploaded before it is added to the Managed Agents session.

```json
{
  "file_id": "file_011CNha8iCJcU1wXNR6q4V8w",
  "type": "file"
}
```